A data analyst at a hotel group is color-coding a board of security safeguards: green, amber and red. She needs to know what each verdict from the administrators means before she picks the colors.

Those verdicts arrive in the Compliance API activity `org_security_control_attestation_updated`, read from `GET /v1/compliance/activities`. Its `status` and `previous_status` fields share four possible values: `accepted_risk`, `completed`, `control_failed` and `unspecified`.

With `completed`, an administrator attested that the organization meets the control. With `control_failed`, the administrator attested that it does not meet the control. With `accepted_risk`, the administrator attested that the organization accepts the risk of not meeting it. She chooses green for `completed`, red for `control_failed` and amber for `accepted_risk`, and labels the board as showing what administrators attested.